Two teammates at the Agent SDK workshop (anthropics/agent-sdk-workshop) have opposite wishes. Elena, who is drafting board briefings, wants the best possible output from her agent. Raj is rerunning his ticket agent dozens of times and wants each run to finish sooner. The same setting serves both: `MODEL` in the breakout's Python `config.py`, which selects the main agent's model.

Its default is `"claude-sonnet-4-6"`. The workshop suggests `"claude-opus-4-6"` for quality and `"claude-haiku-4-5"` for speed.

```python
# Elena's config.py
MODEL = "claude-opus-4-6"
```

```python
# Raj's config.py
MODEL = "claude-haiku-4-5"
```

`MODEL` is the setting for the main agent. The workshop's six pre-built sub-agents, the helper agents enabled through `SUBAGENTS`, are each listed with the haiku model.